The thinking display setting on the Claude Messages API controls what text the `thinking_delta` events in a stream carry. With `"omitted"`, they carry no text; this value is the default on Claude 4.7 and later models and on Claude Mythos Preview. With `"summarized"`, they carry a summary of Claude's reasoning. Depending on the model, that summary either streams while Claude thinks or arrives after the reasoning ends.